**Q: Did Anthropic name any real company adopting prompt caching when it came out? I'd love an example to show my team.**

Notion was the customer spotlight in Anthropic's announcement, "Prompt caching with Claude." Anthropic reported that Notion was adding prompt caching, which caches frequently used context between API calls, to the Claude-powered features of its AI assistant, Notion AI. Simon Last, co-founder at Notion, was quoted as saying: "We're excited to use prompt caching to make Notion AI faster and cheaper, all while maintaining state-of-the-art quality." Anthropic added that reduced costs and increased speed let Notion optimize internal operations and give its customers a more responsive user experience.